When a request throws partway through, a car-wash franchise's review-gathering job never reaches the line at the bottom of the script that shuts its browser driver down.

In Anthropic's example loop for the beta browser toolset, run without the tool runner, your code closes the driver, and the closing is tied to the loop's scope. The driver here is `MyBrowser`, a subclass of `BetaAbstractBrowserToolset20260801` built around `backend`, your own browser automation wrapper. The Python SDK version opens it as a context manager:

```python
with MyBrowser(backend, url_policy=url_policy) as browser:
    ...  # the whole request-and-answer loop
```

The TypeScript SDK version puts the loop in `try` and closes in `finally`:

```typescript
const browser = new MyBrowser(backend, { urlPolicy });
try {
  // the whole request-and-answer loop
} finally {
  await browser.close();
}
```

Keep every call inside that scope, because the SDK raises `ToolsetUsageError` for a call made after `close`.